**Authorization numbers in the Decision & Notification subskill**

The Decision & Notification subskill of the Prior Authorization Review skill, in Anthropic's anthropics/healthcare GitHub repository, tells Claude to use unique authorization numbers in the proper format for claims processing. Fake or improper formats are listed as a mistake, and so is approving a request without an authorization number and validity dates. The template for the decision record, `waypoints/decision.json`, shows the fields involved:

```
"auth_number": "PA-YYYYMMDD-XXXXX" or null,
"valid_from": "YYYY-MM-DD" or null,
"valid_through": "YYYY-MM-DD" or null,
```